**Counting unique users and conversations over a date range**

A person who uses a Claude chat project on five days of a requested window counts once for that window, because the number of unique users is calculated exactly across the whole range instead of being added up day by day. The number of unique conversations is not always obtainable on aggregated rows, and in that case it comes back null. On the Claude API's beta Get Chat Project Usage endpoint, used by Claude Enterprise organizations with a `read:analytics` key, these values are `distinct_user_count` and `distinct_conversation_count`.